Topic briefs, produced by `/brief topic [query]` in the `/brief` skill of Anthropic's legal plugin (anthropics/knowledge-work-plugins), synthesize what is available in connected sources and do not substitute for formal legal research. The skill instructs Claude always to note the limitations of the sources it searched. When a topic requires current legal authority or case law, Claude is to recommend that the user consult a legal research platform, such as Westlaw or Lexis, or outside counsel.